**When five documents don't agree**

Amara coordinates a beekeeping association and is preparing a newsletter piece on winter colony losses. Members have sent her five links, some to long PDFs, and the loss rates seem to contradict each other. She also worries that one file may not open at all, and she'd want to know if it was skipped.

The Research Report Writer plugin, found in the Claude marketplace, addresses both worries, according to its listing. With it, Claude takes the links a user provides, or finds sources itself, and reads the text of the most important PDFs and web pages. It shows where the sources disagree and lists what it could not read.

Amara can paste her five links with her question. By the listing's account, she would then see the conflicting loss rates pointed out and any unreadable document named.